A draft from a trusted colleague whose work is still somewhat new to you gets a discerning read. You confirm that it answers the real request instead of a subtly different one, that its facts hold up, and that nothing in it seems invented. The same three checks apply to a finished deliverable from Claude Cowork, and they deserve particular attention during a user's first few tasks.